Priya, a freelance developer, copied her app's credentials from one project into another late on a Friday. Now Zoom refuses to recognize her app and says the client or its secret is invalid.

This matches errors 4702 and 4704 in the OAuth error reference of the Zoom plugin, the partner-built Claude plugin in anthropics/knowledge-work-plugins. Their messages are "Invalid client." and "Invalid client secret." The client ID and client secret are the pair of credentials that identify an app to Zoom. According to the reference, these errors mean the client ID does not match the authenticated client: the ID or secret isn't entered correctly, or the related app doesn't exist.

Priya's first step is to verify that both values are entered correctly in the header. If they are correct and the error remains, the guidance is to contact Zoom for further assistance.